`claude self-hosted-agent-proxy` was added to Claude Code's self-hosted runner in version 2.1.353 as the way to support Claude Tag configurations on self-hosted environments. The support is in public beta and is for Linux. The runner gained a flag in the same release, not available on Windows, that gives commands in the Bash sandbox a stand-in for the session token:

```bash
--hide-token-from-sandbox
```